A local news tool written in Go tracks city council meetings. Agendas are published as PDFs on the city website, and meeting notes arrive as ordinary text. The developer's workaround downloads every agenda and base64-encodes it, and even converts the notes to PDF so that everything follows one path to Claude.

Neither step is needed with the Anthropic Go SDK for the Claude API. The helper `anthropic.NewDocumentBlock`, which builds document content for a message, takes other sources besides `Base64PDFSourceParam`. A PDF at a web address fits `URLPDFSourceParam`, with the address in its `URL` field. Plain text fits `PlainTextSourceParam`, with the text in its `Data` field.

```go
msg := anthropic.NewUserMessage(
    anthropic.NewDocumentBlock(anthropic.URLPDFSourceParam{URL: agendaURL}),
    anthropic.NewDocumentBlock(anthropic.PlainTextSourceParam{Data: notesText}),
    anthropic.NewTextBlock("Compare the agenda with the notes"),
)
```

Each input keeps its original form, and the helper sets `MediaType` and `Type` automatically.